**Is there a Claude plugin for people building serverless apps on AWS?**

Yes. The Claude plugin marketplace lists one called AWS Serverless, at claude.com/marketplace/plugins/aws-serverless. Its listing describes the purpose in one line: "Design, build, deploy, test, and debug serverless applications with AWS Serverless services." The work happens directly from your editor, so the same place where you write code is where you ask Claude to build, deploy, test or debug the application on AWS. To do this, the plugin combines knowledge of AWS serverless services with an MCP server that interacts directly with your AWS serverless resources, and it packages its guidance into three specialized skills.